**Overriding the default consent prompt**

By default, Claude Desktop asks users to approve certain bootstrap-delivered values when `bootstrapUrl` came from a local file or user-scope registry policy, and it skips the question when machine-scoped device management supplied that URL. An admin who wants the opposite result in either case sets `trustBootstrapDelivery`. The bootstrap server can't grant itself trust, because a copy of this key inside its response is ignored. Only two places count: device management and the local configuration file.